**Q: We're letting developers run Claude Desktop sessions on remote machines over SSH. Does that add an outbound host to allow?**

It adds `downloads.claude.ai`. In Claude Desktop on third-party (3P), SSH remote sessions count as enabled when `sshHostAllowlist` is set, and under that condition the perimeter firewall must allow `downloads.claude.ai`.

Traffic to the host is HTTPS on port 443, and an allowlist entry by hostname (SNI) is sufficient, with no path-level rule. Many deployments will have it open already, because devices that use the standard installer always need `downloads.claude.ai` for the VM workspace bundle and the Claude CLI binary.